The value of `scope_id`, the Files API list filter for Claude Managed Agents (beta) session files, has to be the session ID exactly as `sessions.create()` returned it, for example `sesn_011CZx...`. The API validates the ID's prefix, so the string should not be trimmed or rewritten. In TypeScript, passing `session.id` straight through satisfies this:

```ts
client.beta.files.list({
  scope_id: session.id,
  betas: ["managed-agents-2026-04-01"],
})
```